A third-year student with journal deadlines is asked by her study group whether setting up a personalized study tool is worth the time. She wants to know how long setup takes and when the thing starts to fit her.

The law-student plugin in Anthropic's claude-for-legal repository makes its own claim about this. Its cold-start-interview skill asks about the student and writes a practice profile, a config file covering classes, bar jurisdiction and learning style. The note that closes the interview says: "Ten minutes of setup gets you a working profile. A month of use gets you one that reads like you wrote it yourself."

Both figures are the skill's claim. The note ties the improvement to use: tuning positions when output feels off, asking for changes, or redoing one part. Setup starts with `/law-student:cold-start-interview`, and sharing fewer than 10 materials gets the profile flagged `LIMITED DATA`.